A newly appointed chief operating officer at a logistics firm keeps hearing that orders stall somewhere between sales and the warehouse, but nobody can say where. The people who know are the employees doing the work, and she has no time to sit down with each of them.

Ontora, a connector listed in the Claude marketplace at claude.com/marketplace/plugins/ontora, is aimed at this kind of problem. According to its listing, Ontora helps companies understand how work gets done, uncover bottlenecks and improve processes. It does this by gathering knowledge from employees through AI-led conversations. For the operations officer, that means the picture of where orders get stuck would come from what her own staff describe in those conversations. She adds the connector from its marketplace page with the "Add to Claude" button.